A school-bus routing company wants districts to pay for the Claude usage in its planner, and a contractor with limited Console access offers to start right away. Linked billing, a beta feature of the Claude API, lets customers pay through their own Claude organization, but three conditions come before setup.

- Whoever does the work needs the Admin role in the company's Claude organization, for every setup step.
- The back end needs an identity provider that gives it short-lived tokens, used through Workload Identity Federation.
- Anthropic must bill the organization directly for API usage, through prepaid credits or invoiced billing.

If the routing company pays for Claude through a cloud marketplace, it can't bill districts this way. The contractor therefore needs the Admin role, or an admin has to do the setup, and the payment arrangement is worth confirming first.